**Q: Do MCP progress numbers have to be whole numbers out of 100? I'd rather report fractions.**

Fractions are fine. In Model Context Protocol (MCP) version 2026-07-28, both `progress` and `total` in a `notifications/progress` message MAY be floating point. A server could report 0.2, then 0.6, then 1.0 against a total of 1.0:

```json
{
  "jsonrpc": "2.0",
  "method": "notifications/progress",
  "params": {
    "progressToken": "abc123",
    "progress": 0.6,
    "total": 1.0
  }
}
```

Whole numbers such as 50 out of 100 work as well. If you are writing the client, be ready to parse non-integer values. Whichever scale the server uses, `progress` must go up with every notification.